`historical` is the value of the `temporality` axis that Anthropic's clinical-note-extract skill (anthropics/healthcare repository) assigns to past or resolved findings. It has no class of its own in the i2b2 2010 assertion labels, onto which the skill's three axes are projected for benchmark scoring. A historical finding therefore projects to `present`, `absent` or `possible` per the other axes. "History of DVT in 2018.", coded present/historical/patient, ends up as `present`.